An on-call guide for a city parking app's Claude-powered help chat has three blank entries: what a failed call's status code means, how much traffic the account may send, and how to move between API versions. The developer has been filling them in from memory.

Three Claude API references answer these questions:

- `https://platform.claude.com/docs/en/api/errors.md` gives the HTTP error codes, their meanings and retry guidance.
- `https://platform.claude.com/docs/en/api/rate-limits.md` gives the current rate limits by tier and model.
- `https://platform.claude.com/docs/en/api/versioning.md` gives the migration guide URL for each API version.

She links each entry to its page and bases the chat's retry logic on the published guidance. For limits, she notes the account's tier and the model in use, since the figures are listed by both. For an upgrade, she finds the target version and follows its migration guide URL.